An auction house's bids peak in the final evening of a sale, and daily totals hide when its Claude usage climbs. The developer wants a close-up for each sale category, which is stored as a tag on the Claude projects.

`time_bucket_width` in the Usage and Cost Analytics API sets finer buckets, and grouping by project or project tag is in beta with the header `analytics-usage-cost-2026-08-24`:

```
group_by[]=tags.claude_project[category]
time_bucket_width=1h
```

With `1h`, the range can be at most 3 days. With `1m`, it can be at most 6 hours, which suits a single evening. Either width allows up to 1 project tag in `group_by[]`, and either works only when the request has no other dimension such as `model`. Because the request sets `time_bucket_width`, it must also send `ending_at`. A request outside these limits gets a `400` error.